# How to Recover When a Claude Files API Upload Hits the Storage Quota

File storage in the Claude Files API counts against a quota held by the organization. When that quota is exhausted, the API answers with HTTP status 400 and `error_code: "storage_quota_exceeded"`. The documented remedy is to delete files to free up space and then try the upload again.

**1. Confirm the cause.** The upload is this request:

```
POST /v1/files
```

Check the `error_code` in the response. Files API errors also include a `details` object that holds the same code. For a full quota its type is `StorageQuotaExceededErrorDetails`. The other two types are `FileExpiredErrorDetails`, which accompanies `file_expired`, and `FileNotDownloadableErrorDetails`, which accompanies `file_not_downloadable`. Continue with these steps only if the code is `storage_quota_exceeded`.

**2. See what is stored.** Listing uses the upload path with a different method:

```
GET /v1/files
```

Pick out the files that are no longer needed.

**3. Remove them.** The Delete File operation takes the identifier of one file in its path, in place of `{file_id}`:

```
DELETE /v1/files/{file_id}
```

Repeat this request for each file chosen in the previous step.

**4. Send the upload again.** Once space has been freed, repeat the original call:

```
POST /v1/files
```

The order matters, since the error reports that the organization's quota is used up, and deletion is the step that makes room for the new file.